**The `MEETING_STATUS_INMEETING` callback as the signal to fetch controllers**

`MEETING_STATUS_INMEETING` arrives through the `onMeetingStatusChanged` callback of the Zoom Windows Meeting SDK. The Zoom plugin's Windows Meeting SDK authentication guide tells developers to always wait for it before fetching meeting controllers, the objects that manage audio, video and chat. The guide names getting controllers before joining as a common mistake. Its example listener calls `SetupControllers()`, a helper function that fetches the controllers, from the matching case in `onMeetingStatusChanged`:

```cpp
case MEETING_STATUS_INMEETING:
    std::cout << "[MEETING] IN MEETING - Controllers now available!" << std::endl;
    g_inMeeting = true;
    SetupControllers();  // NOW safe to get controllers
    break;
```